A platform engineer generates dozens of subagent definitions from a spreadsheet and passes them to Claude Code with `--agents`. The launch fails with `Error: Invalid --agents configuration:` and a list of problems that ends in `…and 14 more`. He scrolls up, looking for the missing lines, and suspects his terminal cut them off.

Claude Code itself shortened the list. When an invalid `--agents` value yields more than 20 problem lines, it prints the first 20 and replaces the remainder with `…and N more`, where N counts the lines left out. His value therefore has 34 problem lines, not 20.

He corrects the problems that are visible, adjusting his generator where the same mistake repeats, and runs the command again to see what remains.